An agent managing ad campaigns can call a function in the agency's own code that changes bids, and the first draft of the client runs that function on every request. A Claude Managed Agents (beta) client that follows dynamic workflow runs checks the permission first. It runs and answers a custom tool call (a tool your code executes) only when the `agent.custom_tool_use` event has `evaluated_permission` equal to `"allow"`.

```python
case "agent.custom_tool_use" if event.evaluated_permission == "allow":
    result = call_tool(event.name, event.input)  # your own function
```

TypeScript puts `if (event.evaluated_permission !== "allow") break;` at the top of the case.

Calls that pause for confirmation (`always_ask`, or `auto` with no determination) arrive as `ask`. This branch skips them, and they wait indefinitely unless a separate branch answers them. Deny when unattended, and never allow every call, which would turn `always_ask` into always allow.